**Which simulator did Claude use?**

Freelance developer Lucía keeps several iOS simulators on her Mac. A layout check that Claude ran from Claude Desktop passed, but she isn't sure which device it ran on, and she has been scrolling through old conversations to find out.

If she exports Claude Code's OpenTelemetry events, `claude_code.host.mobile_simulator.action` (Claude Code v2.1.213 or later) answers the question. `sdk_host.device_id` identifies the device that the call targeted, such as a simulator's unique device identifier (UDID) in uppercase. `sdk_host.device_id_kind` says what kind of identifier it is, such as `"udid"`. `sdk_host.device_specified` is `"true"` when the call named a target device and `"false"` otherwise.

Some events have no `sdk_host.device_id`. It is absent when Claude Desktop found no device for the call, and on some actions, such as `build`.